Four out of five tickets come back unsolved from a payroll vendor's code-repair agent, which runs Claude Fable 5.2 with each turn held to 16,384 tokens to keep bills down. That output cap, the per-turn token limit, is the likely cause.

Anthropic tested Claude Fable 5.2 at `high` effort, its default on the Messages API, on internal repository tasks (133 scored per cap), where a turn that reached the cap ended the attempt:

| Output cap | Solved | Cost per attempt (list prices) |
| --- | --- | --- |
| 16,384 | 19.5% and 21.1% (two runs) | $6 USD |
| 64,000 | 77.4% (one run) | $19 USD |

A single run at 128,000 solved 78.2%. The tight cap cut the cost per attempt to about a third but the solve rate to about a quarter. The vendor should try 64,000 tokens and compare cost per solved task.